Adding a second quality column to an eval table for a Claude app takes an edit in two places. The report has to learn that the column exists, and each case has to supply a value for it. In the `/claude-api build-eval` layout, the first job is done by declaring the id and label under `metrics` in `.claude/hillclimb/<flow>/_state.json`. The second is done by the runner, which fills all declared ids in the `grade` dict of every `results.jsonl` row, as in `{"precision": 1.0, "recall": 1.0, "specificity": 0.0}`.